Claude Fable 5.2 and Claude Mythos 5.2 produce reasoning that most models can't read. When a conversation switches away from them, the Claude API drops that reasoning for turns running on any other model except Claude Opus 5.6. Switching between the two themselves keeps it. Retries on Claude Fable 5.2's permitted fallback targets are among the turns for which the reasoning is dropped.